Changing how a published plugin is labeled in the UI is done by setting or updating `displayName` in its `claude-plugins-official` marketplace entry. Editing the slug itself causes trouble: existing users installed the plugin under that identifier, and changing it leaves them with a `plugin-not-found` error. For this reason the anthropics/claude-plugins-official README treats the `name` field as immutable once a plugin is published.